**`x-mcp-header` parameters that are `null` or absent**

`x-mcp-header` is the schema annotation with which a Model Context Protocol (MCP) server asks clients to mirror a tool parameter into an `Mcp-Param-{Name}` HTTP header. The annotation does not produce a header on every call. In the Streamable HTTP transport of protocol version 2026-07-28, the client MUST omit the header when the parameter's value is `null` or when the parameter is not in the arguments. In both cases the server MUST NOT expect the header.